A running result is the answer that an async tool loop on Claude Platform gives when it starts a slow tool in the background. It is a Messages API `tool_result` block that carries the call's `tool_use_id`, the field `"status": "running"`, and short content saying that the work has begun. In Python, for a test run of the package named in `package`:

```python
{
    "type": "tool_result",
    "tool_use_id": tool_use_id,
    "content": f"Started the tests of {package}. They are still running.",
    "status": "running",
}
```